Once a Zoom bot has an I420 video frame, the Zoom plugin's meeting-bots guide (anthropics/knowledge-work-plugins repository) offers two ways to use it. For real-time processing the frame can be converted to OpenCV, but only after its planes have been copied into one contiguous buffer. For later processing the raw YUV can go to a file. The file receives a plane of width × height bytes followed by two planes of (width/2) × (height/2) bytes, taken from `GetYBuffer()`, `GetUBuffer()` and `GetVBuffer()` respectively.

```cpp
// Option 1: Save raw YUV for later processing
yuvFile.write(data->GetYBuffer(), width * height);
yuvFile.write(data->GetUBuffer(), (width/2) * (height/2));
yuvFile.write(data->GetVBuffer(), (width/2) * (height/2));
```